**Memory migration turned on after a computer has migrated**

Memory migration, the word-for-word copy of memory from Claude (third-party) into Claude Enterprise, isn't limited to the moment a computer first migrates. Claude (third-party) means Claude Desktop running on a cloud provider. Anthropic enables memory migration per organization, and if it does so after a computer has already moved to Claude Enterprise, Claude copies the memory on that computer anyway. The condition is that `importThirdPartyHistoryIntoOrgUUID` remains deployed there.